Samir, a paralegal whose firm uses Claude on a Team plan, heard from a friend that everything Claude remembers can be downloaded as files. He can't find the button, and neither can the firm's owner.

The feature is Export memory, part of Claude's new memory experience. It downloads Claude memory as a .zip of Markdown files. On the web or Claude Desktop, a user goes to Settings > Your Claude and selects "Export" next to Export memory.

Several conditions hide the option. It doesn't appear if memory is off or if data export is blocked. On Team and Enterprise plans, users see it only when "Allow members to export their own data" is on for their organization. Owners on those plans don't see it, which explains the owner's screen. For Samir, the things to check are whether memory is on, whether export is blocked, and whether that organization setting is enabled.